Wen maintains a desktop assistant that calls tools on MCP servers. She has written code to poll long-running jobs, and she wants servers to know that her app can accept a job handle in place of an immediate answer.

In the Model Context Protocol (MCP) Tasks Extension proposal SEP-2663 (created 2026-04-27, status Final), a client signals support for tasks, which are asynchronous handles for tool calls, in its per-request capabilities. The proposal's example puts the declaration inside `params._meta` of the `tools/call` request, listing `io.modelcontextprotocol/tasks` under `extensions`:

```json
{
  "jsonrpc": "2.0",
  "id": 2,
  "method": "tools/call",
  "params": {
    "name": "hello_world",
    "arguments": {},
    "_meta": {
      "io.modelcontextprotocol/clientCapabilities": {
        "extensions": {
          "io.modelcontextprotocol/tasks": {}
        }
      }
    }
  }
}
```

Declaring support does not force a task, because the server decides per request whether to create one. Wen should check the current MCP specification for changes made after the proposal was finalized.